**`fromEnv()` as the gate for tracing environment variables, and what outranks them**

`fromEnv()` decides whether an Anthropic Java SDK client reads the OpenTelemetry environment variables at all: a client built without it does not read them. Three Java system properties take precedence over the environment:

- `anthropic.openTelemetry`
- `anthropic.openTelemetryTracesContentMode`
- `anthropic.openTelemetryTracesMaxContentBytes`

Both of these forms build a client with `fromEnv()`:

```java
var client = AnthropicOkHttpClient.fromEnv();
var built = AnthropicOkHttpClient.builder().fromEnv().build();
```